Picking a timeout for a Claude API call in Go starts with asking what should be cut short. If the answer is the total time, first try and retries together, pass the Anthropic Go SDK method a context created with `context.WithTimeout`. If a single slow attempt should be abandoned, the request option for that is `option.WithRequestTimeout()`. If the worry is a gap in data after streaming has begun, the SDK already fails such a stream after 5 minutes of silence. That allowance changes through `option.WithStreamIdleTimeout()`, given to the client or the request, where `0` switches the idle limit off.